The Lloyd plugin by The L Suite comes with two tools, according to its Claude marketplace listing:

- `get_peer_insights`
- `find_vendors`

Lloyd provides in-house counsel insights drawn from the collective knowledge of The L Suite community, and it is available to members of The L Suite only.